Text runs out of its box on a museum's exhibit page, but only sometimes, and the curator can't say when. Dawit, the site's maintainer, needs a way to pin it down.

Anthropic's article "Build responsive web layouts" (October 10, 2025) describes the usual procedure. Developers open the browser's dev tools, switch to responsive design mode and manually drag the viewport width to find the exact pixel where things go wrong. They then inspect elements, examine computed styles and trace how parent container constraints affect child elements.

The cause may be spread out. A layout that overflows at 843px, in the article's example, might not result from a single CSS rule but from the interplay of parent container widths, child element padding and font-size calculations. Each fix also requires re-testing across multiple viewport widths to make sure it introduces no new issues elsewhere.